**I added one credential to a Claude Tag Bundle and got two Activity Feed events, one of them about a "rule". Is that a duplicate?**

No. A proxy rule is either a domain entry or the hosts and paths that get a Bundle credential, so credentials trigger rule events too. Adding a credential, deleting it, or changing its hosts records a credential event plus a rule event.

The rule events are:

* `ccr_agent_proxy_rule_created`: a domain entry or credential was added.
* `ccr_agent_proxy_rule_updated`: a domain entry changed, or a credential's hosts or paths changed.
* `ccr_agent_proxy_rule_deleted`: a domain entry or credential was deleted.

Your pair is `ccr_agent_proxy_credential_created` and `ccr_agent_proxy_rule_created`. The Claude Tag API is in beta for Claude Enterprise organizations only.